Difficulty explaining a choice is a warning sign in Claude Enterprise planning, and such a choice should be reconsidered before it is shared with stakeholders. The test is whether it leads back to what the organization set out to achieve. For the Claude Academy example company Pluto, that means weekly active usage in every business unit by quarter's end, with no security escalation from its regulated Payments & Trust function. Another company's answers may differ from Pluto's, and each difference should connect to that company's own written rollout objective.